A shopping assistant for camera gear uses the Claude API and a lookup tool to quote current prices. Nobody has touched its code since spring, yet its test score keeps sliding. In one failed case the assistant gave today's price for a lens, and the expected answer listed the old one.

The problem is staleness. Eval cases that reference live facts, such as prices, dates, API responses or library versions, depend on gold answers (the expected answers used for grading) that were true when someone last checked. Against a stale key, a currently correct answer is marked wrong.

The developer should pick out the cases that rest on live facts and ask when their gold answers were last verified. Prices that have changed need re-verifying before the falling score is treated as evidence about the assistant.